**I have a pile of scanned documents where Ctrl+F finds nothing. Is there something in the Claude marketplace that fixes that?**

GetSearchablePDF is built for that problem. It is a connector listed in the Claude marketplace that turns scanned PDFs into searchable PDFs within the chat. It works by adding a text layer to the file, so the words in the scan can be searched, selected and copied. The connector is not limited to PDFs: it also adds a text layer to images in PNG and JPEG format, so a page you have saved as a picture can be made searchable as well.